**How Claude Code starts its MCP servers**

At launch, Claude Code connects to the Model Context Protocol (MCP) servers it is configured to use. Several environment variables shape this phase.

Parallelism depends on the kind of server. Local servers that communicate over stdio connect up to three at a time, a limit held in `MCP_SERVER_CONNECTION_BATCH_SIZE`. Remote HTTP and SSE servers connect up to 20 at a time, governed by `MCP_REMOTE_SERVER_CONNECTION_BATCH_SIZE`.

`MCP_TIMEOUT` is the timeout for server startup, in milliseconds, and defaults to 30000 (30 seconds). It is easily confused with `MCP_TOOL_TIMEOUT`, which covers tool execution instead and defaults to 100000000 milliseconds, about 28 hours. A server that is slow to boot calls for the first variable.

Claude Code can also probe servers for MCP protocol revision 2026-07-28. `MCP_PROTOCOL_NEGOTIATION` controls that probe on the v2 MCP client runtime outside compatibility mode. With `auto`, the server kinds that support the probe are probed, and with `legacy` the probe is off. Leaving it unset still probes those kinds, though some servers can be skipped.

The discovery cache stores entries for remote HTTP or SSE servers used before. It is off by default unless a gradual rollout enabled it for the account, and `MCP_DISCOVERY_CACHE=1` turns it on. An entry is used without a refresh for `MCP_DISCOVERY_CACHE_TTL_S` seconds, 900 by default. At a start where the entry has passed that age, Claude Code uses it anyway and refreshes it in the background. Past `MCP_DISCOVERY_CACHE_MAX_STALE_S`, 4 hours by default, the entry is discarded. That maximum age also caps the TTL value.

```bash
export MCP_TIMEOUT="60000"
export MCP_SERVER_CONNECTION_BATCH_SIZE="5"
claude
```